A business development rep whose team uses Smartlead asks whether Claude can put a batch of leads into an automated series of emails there, and whether anything goes out right away. In the contact-actions skill of the partner-built Common Room plugin, the action for this goal is `enroll_in_sequence`. It enrolls contacts in a sequence, cadence or flow in Outreach, Salesloft, HubSpot, Gong, Apollo, Groove, Nooks, Smartlead or Zoom Engage, so his tool is on the list. On timing, the skill is direct: enrolling in one of these sends messages now and on the sequence's schedule. The skill also says Claude never runs without the seller's approval, and that the approval states a sequence, cadence or flow sends real outreach.